**Q: Have a case ID. How do I pull just that case from the Claude Compliance API?**

Call Get Review Case, which reads one review case. It is a GET request in the Claude Platform's beta Compliance API, and the case's identifier goes in the path in place of `{case_id}`:

```
GET /v1/compliance/review/cases/{case_id}
```

This is the single-case counterpart to List Review Cases, `GET /v1/compliance/review/cases`, which lists the cases of every organization that the API key can reach. Sending your conclusion on the case is a separate operation, done with `POST /v1/compliance/review/cases/{case_id}/respond`.